# Lecture notes: preserved thinking meets compaction on Claude Platform

**The tension.** Claude models with preserved thinking run a *prefix check*: each thinking block sent back from an earlier turn is checked against the conversation that produced it. Compaction replaces older messages with a summary carried in a compaction block, so part of that conversation is gone. The check tolerates this particular substitution when the API wrote the summary.

**Who is affected.** The topic matters only to an application that does two things together: it returns thinking blocks to a model with preserved thinking, and it keeps turns after the compaction block (or after its own summary or cut). *Kept turns* means the turns following the block. Some are recent turns held out of the compaction request on purpose. Others arrived during background compaction, while the API was still writing the summary.

**The three conditions.** Thinking in kept turns remains valid only while all of these are true:

1. Every compaction request made since the thinking was produced ran on a model with preserved thinking.
2. The kept turns come immediately after the summarized messages and are sent unchanged.
3. `system` and `tools` match across the requests that produced the thinking, the compaction request and the requests afterward. A tool marked `defer_loading: true` that nothing has referenced is exempt.

**Availability.** The feature is in beta behind the header `compact-2026-09-04`. Supported models are `claude-fable-5-2`, `claude-fable-5-1`, `claude-mythos-5-2`, `claude-mythos-5-1`, `claude-opus-5-6`, `claude-opus-5-5`, `claude-sonnet-5-6`, `claude-sonnet-5-5` and `claude-haiku-5-5`. Five platforms offer it, each as a beta: the Claude API, Amazon Bedrock, Claude Platform on AWS, Claude Models on Google Cloud (Google managed) and Microsoft Foundry.